**Q: How do I lay out skills inside a Claude Code plugin, and how do users get them?**

Create a `skills` directory in your plugin project. Its file structure is similar to that of the `.claude` directory: every skill has a folder of its own, and each folder contains a `SKILL.md` file. A plugin with two skills could be laid out like this:

```
skills/accessibility-audit/SKILL.md
skills/performance-check/SKILL.md
```

Next, distribute the plugin to a marketplace. From there, other users can discover it and install it into Claude Code themselves, which lets the skills travel across repositories instead of staying in one project.